**The tidy summary trap**

The tidy summary trap is a pitfall of unsupervised Claude Code runs. Claude's write-up of the work reads perfectly fine, while the actual changes include a file that you never expected the run to touch. The summary won't tell you about that file. The diff, the record of what really changed that you read with `git diff`, will show it. A clean write-up is not proof of clean code, so the diff has to be read regardless of how good the summary looks.